**My understanding was that an expired file in Claude's Files API just gets skipped: the message goes through without it, and the file itself is wiped. Have I got that right?**

Neither half holds. A Claude API message that references an expired file fails, so any request still carrying that file's ID will not succeed after the expiry time. In the Go SDK, that time comes from `ExpiresInSeconds` at upload and is reported in `ExpiresAt`.

As for the wiping, expiry is not a guaranteed-deletion control. A file that messages can no longer use has not necessarily been deleted. Before you depend on expiry for data handling, read the File expiration section at `https://platform.claude.com/docs/en/build-with-claude/files.md`.